A member who can't use Claude Science (beta) in Claude because the admin hasn't set it up should ask the admin to switch it on. One way to ask is the **Request access** option, if it appears at claude.ai/science. Provided the feature is available for that organization, the admin enables it at claude.ai/admin-settings/claude-science. Where the organization itself hasn't been given access yet, adding standalone app work to Claude at claude.ai/move-claude-science may still be possible during the wait, with the admin's permission.